A senior advisor wants to tell a client which private funds are doing best and which are too young to judge. One fund lacks a return figure, and since all its cash flows are visible, his junior suggests having Claude work it out.

The `/alts-brief` skill in Anthropic's Claude for Financial Advisors plugin sets a pass-through rule for performance metrics. Claude reports IRR, TVPI, DPI and RVPI (the internal rate of return and three multiples of paid-in capital) as the alts platform computed them, and it cites the platform on the numbers. Claude may narrate and rank the metrics, naming best and worst and separating early funds from mature ones, which gives the senior advisor his talking points. It never recomputes a metric and never derives one that the platform didn't return, so the junior's suggestion falls outside what the skill allows.